**Decision guide: does the Riverside plugin cover the task?**

A podcaster looking through the Claude marketplace can check a task against what the Riverside plugin is listed as doing. The questions below follow its listing at claude.com/marketplace/plugins/riverside.

*What platform is the plugin for?* It is for Riverside, which the listing calls a "podcast and recording platform".

*Does the task involve finding an episode or a session?* Browsing recordings is one of the listed functions, so looking through recorded material falls within the plugin's described scope.

*Is the goal to locate something a guest said?* Transcript search is the matching function. A host who remembers a phrase but has forgotten which episode it came from would search the transcripts, which are the text versions of the recordings.

*Does the work concern handling existing material?* The listing includes managing content among the things the plugin does.

*Is a short excerpt meant for a video or social service?* Clips can be published through the plugin, and the listing names Instagram, TikTok, and YouTube as the places they can go. A clip intended for any of those three matches the description.

*Has Anthropic marked the plugin in any way?* Yes. Riverside appears in the Claude marketplace as an "Anthropic verified" plugin.

A task fits the listed scope of the Riverside plugin when it comes down to one or more of these four actions: browsing recordings, searching transcripts, managing content, or publishing clips to YouTube, TikTok, or Instagram.